# Pairing session: who really approved the refund?

Two developers look at a Claude Managed Agents session that was created with async tools, so the agent continues working while tool calls are open. It has two custom tools, `ask_manager` and `issue_refund`.

**Mira:** The agent calls `ask_manager` first, so no refund goes out until someone says yes.

**Tomas:** Nothing enforces that order. A tool that asks a person holds up only its own call, and the agent's other work carries on. Put `always_ask` on `issue_refund`, or have the code that issues the refund check the approval.

**Mira:** My refund code could look for a result on the `ask_manager` call.

**Tomas:** A result isn't proof. A script that the agent started can send a custom tool's result itself, if its calls can use a credential that the API accepts for that. When a result appears before you send yours, someone else wrote it. For a later one, the call ID won't tell you the author.

**Mira:** Then a confirmation on `issue_refund` is safe.

**Tomas:** Only while the agent has no Developer API key or Claude API access token, because a script with either can confirm its own call. Never hand it one. A self-hosted worker's AWS or Google Cloud credentials open the same door, so tool calls should run where they can't reach those credentials or the cloud metadata server.

**Mira:** With that fixed, what does the manager's "allow" cover?

**Tomas:** The call's input and nothing more. Files, the shell's working directory and its variables can be changed by other calls during the wait. If the refund reads its amounts from a file, that file may differ from what the manager saw. An allowed call can also start while an earlier call still waits, and the agent may reach the goal by another route before anyone answers.